A marketing specialist built a reusable set of brand-writing instructions for Claude and tried to release it to the whole company, but colleagues cannot see it. Her admin, Grace, can learn why from the Claude Compliance API's `GET /v1/compliance/organizations/{organization_id}/settings` response.

The entry `claude_ai_skill_publish_policy`, of type `skill_publish_policy`, matches the admin setting "Publishing". It states what happens when a member publishes a skill or plugin to the organization:

- `open` publishes it without review.
- `review` holds it until an administrator approves.
- `off` refuses it.

With `review`, the specialist's skill is probably waiting for approval. Even `open` is no guarantee for a given person, because a member's role can limit publishing further, and this endpoint does not reflect limits that come from roles.